**`client_assertion` and `client_assertion_type`**

`client_assertion` holds a JWT that authenticates your app, and `client_assertion_type` declares its format. Both belong in the pushed authorization request that your back end sends to `auth.claude.com` to start a Linked billing approval (Claude Platform OAuth, beta). In Python, the JWT can be read from a file on each request:

```python
import os
from pathlib import Path

auth_fields = {
    "client_assertion_type": "urn:ietf:params:oauth:client-assertion-type:jwt-bearer",
    "client_assertion": Path(os.environ["CLIENT_ASSERTION_FILE"]).read_text().strip(),
}
```